**When two people edit the same self-hosted Managed Agents settings file**

One operator adds a `console` section near the top of the settings file, and a colleague later appends another `console` section at the bottom. A self-hosted Claude Managed Agents server treats same-named sections like these as a settings error. The repair is a merge: bring the entries from both places together under one section, save the file, and perform a restart. In the server log, the clue to search for is `a key is written twice`.